# Stopping Claude from invoking any skill

A Claude Code user who wants Claude to invoke no skills at all doesn't need to list them one by one. Blocking the tool that Claude uses to call skills covers every skill in a single step. Open `/permissions` and put this entry among the deny rules:

```text
Skill
```

That one word names the Skill tool, and denying it turns off all skills.